**Q: Is the customer filter on the External Storage list named `user_profile_ids` everywhere? It worked in TypeScript, and now I need the CLI and Java versions.**

Only Python, TypeScript and Ruby spell it `user_profile_ids`. External Storage is the Claude Admin API's name for buckets registered under Enterprise Frontier Safeguards, and the user profile filter on its list call varies by language:

- CLI: `--user-profile-id`
- Java: `.addUserProfileId()`
- Rust: `.user_profile_ids()`
- C#: `UserProfileIds`
- Go: `UserProfileIDs`
- PHP: `userProfileIDs`

Java and Rust set the filter through methods. Note the singular form in the CLI flag and the Java method, and the capital `IDs` in Go and PHP against `Ids` in C#. All of them map to `user_profile_ids[]` on `GET /v1/organizations/external_storage`, which allows up to 10 IDs.